**Thinking: status and data retention**

Thinking, Claude's reasoning ahead of an answer, has stable status on seven platforms:

- Claude API
- Amazon Bedrock
- Amazon Bedrock (bedrock-runtime)
- Claude Platform on AWS
- Claude Models on Google Cloud (Anthropic managed)
- Claude Models on Google Cloud (Google managed)
- Microsoft Foundry

The feature is also eligible for zero data retention (ZDR). That eligibility has a qualification: restrictions apply to Covered Models.